**Tidying an admin panel's role labels and workspace list**

Ingrid's internal admin panel prints each role's `name` in a dropdown. It also downloads every workspace and discards all but the handful that a page needs.

Both parts can be updated with newer releases of the Anthropic TypeScript SDK. Version 0.132.0 (2026-10-07) added `display_name` to RBAC (role-based access control) roles and deprecated `name`, so the dropdown should read `display_name` from now on.

The list workspaces method gained two options. Version 0.132.0 added an `include_default` parameter, and version 1.5.0 (2026-11-04) added an `ids` filter. With 1.5.0 installed, Ingrid passes the workspace IDs that she wants in `ids` and removes her client-side filtering. Coming from a 0.x release, she also has to account for 1.0.0 (2026-10-21), whose new API version was marked as a breaking change.